**The `tool_use` content block**

A `tool_use` block is the part of a Claude API response that requests a tool. A text block can come before it, so the Claude Cookbook customer service agent recipe (April 3, 2024, Python, model set to `claude-opus-5-5`) finds it by type. The expression below picks only the first `tool_use` block. The code then reads the block's `name`, `input` and `id`; an ID looks like `toolu_019F9JHokMkJ1dHw5BEh28sA`.

```python
tool_use = next(block for block in response.content if block.type == "tool_use")
tool_name = tool_use.name
tool_input = tool_use.input
```